**Q: What does Claude Code do when a tool call comes out garbled and can't be parsed? Does it keep trying forever?**

No, the retries are capped at two. Claude Code 2.1.307, released October 21, 2026, improved recovery from unparseable tool calls: Claude Code retries the call up to twice before it gives up. If a retry produces a call that parses, that error ending isn't reached. If both retries are used up, Claude Code ends the turn with an error. On 2.1.307 or later, then, seeing that error means the retries came first. Running `claude --version` shows whether your installation includes the improvement.